Waiting on the slowest MCP server ended for `--mcp-config` connections on April 1, 2026, when Claude Code 2.1.89 put a 5-second bound on them. For `-p` mode, the release went further and offered a way to avoid the MCP connection wait altogether. The switch for that is `MCP_CONNECTION_NONBLOCKING=true`.